To tell a Claude Managed Agents agent that an MCP server exists at `https://api.githubcopilot.com/mcp/`, PHP code supplies two values: a label, here `'github'`, and the address. Tokens stay out of this declaration and are stored in a vault, the Managed Agents credential store. The Claude PHP SDK class that wraps the label and address is `BetaManagedAgentsURLMCPServerParams`, and its instances are listed under `mcpServers:` when the agent is created through the beta `$client->beta->agents->create()`. The snippet assumes SDK 1.0.0+; older releases want `type:` on most `::with()` calls.

```php
use Anthropic\Beta\Agents\BetaManagedAgentsURLMCPServerParams;

$github = BetaManagedAgentsURLMCPServerParams::with(
    name: 'github',
    url: 'https://api.githubcopilot.com/mcp/',
);
// passed as mcpServers: [$github]
```